Priya, a data engineer, hides her AWS keys from the commands Claude Code runs in its sandbox. Her keys are `mask` entries in `sandbox.credentials.envVars`, so commands see placeholder values and the sandbox proxy re-signs their SigV4 requests. Some requests still fail at the proxy, and she wants to control how they are handled.

The setting for this is `sandbox.credentials.sigv4`. It covers the three AWS request forms the proxy can't re-sign:

- `streaming`: aws-chunked streaming uploads
- `presigned`: presigned URLs
- `sigv4a`: SigV4A asymmetric signatures

Each takes `"deny"` or `"passthrough"`. The setting applies only to requests signed with a masked pair's placeholder access key ID. Its scope is user or managed settings, so Priya puts it in `~/.claude/settings.json` rather than her repository's `.claude/settings.json`.